Wedding planners upload guest lists, and a background job asks Claude Sonnet 5.6 for a seating chart with one ordinary, non-streaming Claude API call. For the largest weddings, the "why these tables" panel comes back blank. The developer expected at least half an explanation.

That panel shows the thinking summary, requested with `display: "summarized"`. Claude Sonnet 5.6 and Claude Opus 5.6 deliver a `thinking` block's summary only after the reasoning in that block ends. On the big lists, `max_tokens` cut the reasoning off, so the block has no summary at all. A refusal or an error that interrupts the reasoning has the same effect.

Streaming makes no difference here, since the rule covers streaming and non-streaming requests alike. The job should check the response's stop reason, handle errors, and accept an empty `thinking` field.